A DevOps engineer is moving a colleague's prototype from a laptop to a shared server and copying over its settings. One line in the startup command gives him pause:

```bash
DEV_JWKS_PATH=dev_jwks.json python app.py &
```

The prototype is the Python reference bootstrap server for Claude in Office, from Anthropic's `anthropics/financial-services` repository. It validates each caller's Entra ID token before returning skills and MCP servers.

Setting `DEV_JWKS_PATH` makes the server trust a self-issued signing key instead of Microsoft's, which is how it runs locally with a fake token. With the variable set, the server refuses to start unless it is bound to `127.0.0.1`. The README's warning reads: "**Never** set it in a deployed environment."

He leaves the variable out, sets `TENANT_ID` to the company's real tenant GUID, and starts the server with `python app.py`.